**Where a new streaming test case goes in anthropic-sdk-python**

A contributor with a new streaming case to cover in anthropic-sdk-python extends existing tests. "Don't start a new test file for them," says CLAUDE.md, the repository's guide for people and AI working on the Anthropic SDK for Python. The existing tests are fixture-based, which means they work by replaying responses that were recorded earlier and kept in `fixtures/`. The location for adding the case is `tests/lib/streaming/`.